The Code Modernization plugin for Claude Code leaves six decisions to a person and never makes them itself. They are the five answers to the preflight readiness questions, the business rules that look wrong (handled in `review`), approving the brief (the phased plan), accepting any difference the proof finds between old and new behavior, signing the proof, and applying the security patch.